Two teammates at a sales-training startup are splitting a project. Ines is building a screen that shows chat messages and the current talker during a Zoom role-play; Raúl is building a tool that analyzes the audio afterward from a live capture. Each needs to know what data will reach them.

The Zoom plugin for Claude's event-subscription guide assigns them different systems. The Zoom Meeting SDK provides in-meeting events: `onUserJoin`, `onActiveSpeaker`, `onUserUpdate` and `onReceiveChatMsg`. Ines can use `onActiveSpeaker` and `onReceiveChatMsg` for her screen.

RTMS, the real-time media pattern, provides participant events plus audio/video streams and transcripts, which is what Raúl needs. In the guide's example, a client subscribes over the RTMS WebSocket like this:

```javascript
ws.send(JSON.stringify({
  type: 'subscribe',
  mediaTypes: ['audio', 'transcript', 'chat']
}));
```

Both systems are meeting-specific, so neither teammate receives events from other meetings in the account.